**Q: Am I right that with Claude Cowork in an enterprise deployment, I can give one team web search and connectors without turning those on for everyone?**

Yes. Role-based access controls for Claude Cowork enterprise deployments let admins decide who gets what by group. In practice, an admin creates groups, assigns custom roles, and scopes which capabilities each team can use. The capabilities that can be scoped include Cowork, Code, web search and connectors, and Anthropic notes that there are more beyond those four. One team can therefore have web search and connectors while another team has a different set. Anthropic covers these controls in its on-demand webinar "Deploying Claude Cowork across the Enterprise — with PayPal."